**Can Claude view the screen or drive a browser in Claude for Government?**

A user of Claude Desktop on Claude for Government cannot have Claude watch the screen and operate the mouse and keyboard, because that feature, called computer use, is not offered. Neither the built-in browser nor Claude in Chrome is offered either. Developers who want Claude to look at an app served from a local development server can still get that preview by working in Code, the software development mode.